`AssumeConsole`, the IAM action for opening the Claude Console, is absent from the per-customer workspace isolation policy on Claude Platform on AWS. That policy allows `aws-external-anthropic:*` on one workspace ARN and optionally `CallWithBearerToken` on `Resource: "*"`. The wildcard might seem to include `AssumeConsole`, but the action does not bind to a workspace ARN, so a statement scoped to that ARN never grants it. No other statement in the policy names it either. A role limited to one workspace should not have `AssumeConsole`.